Nadia administers phones for a university and needs a second admin profile that is almost the same as an existing one. Scanning for a create call, she finds none by that name. In the Zoom Phone API, `POST /phone/roles` is the operation `DuplicatePhoneRole`, and it duplicates a phone role.

```
GET    /phone/roles            ListPhoneRoles
POST   /phone/roles            DuplicatePhoneRole
GET    /phone/roles/{roleId}   getRoleInformation
PATCH  /phone/roles/{roleId}   UpdatePhoneRole
DELETE /phone/roles/{roleId}   DeletePhoneRole
```

She can list phone roles with GET on the collection path, duplicate one with POST, and then work on a single role through its `roleId`: GET returns role information, PATCH updates the role and DELETE deletes it. The Zoom Phone reference of the Zoom plugin in Anthropic's knowledge-work-plugins repository lists these under Phone Roles, with `https://api.zoom.us/v2` as the base URL.